**`AssumeConsole`: resource value and reach**

`aws-external-anthropic:AssumeConsole` authorizes the AWS Console federation flow, in which a principal signs in to the Claude Console from the Claude Platform on AWS service page. The action maps to no route and binds to no workspace ARN, which is why the granting statement needs `Resource: "*"`. The resulting Claude Console session spans the entire organization instead of a single workspace. Only principals who may see and act on the whole organization should receive it.